To arrive at a quote grounded in a business's own history, Claude is instructed to move through three stages: look for similar past jobs, derive the new price from one of them with adjustments for the differences and the calculation stated openly, and then compare the outcome with the owner's rate card when there is one. This sequence is the pricing method of the proposal-builder skill in Anthropic's small-business plugin.